Pre-existing intellectual property should stay with the party that already owns it; that is the stated position when Claude reviews IP clauses. The review then moves to IP created during the engagement, the reach of work-for-hire provisions, open source considerations, and feedback clauses granting rights in suggestions or improvements. License grants are checked on four points: scope, exclusivity, territory and sublicensing rights. This guidance comes from Anthropic's `/review-contract` skill in the legal plugin for in-house legal teams.